The Platform Zero Data Retention terms, once a Claude Platform vendor accepts them, turn on zero data retention (ZDR) access to the models they cover in every workspace without 30-day retention, including the Default Workspace. End customers (the vendor's customers) that Anthropic hasn't approved would get ZDR there. The vendor therefore finishes separating traffic first, unless it uses only a model that Anthropic gave a later date.